Tool-based organization gives a Claude Code plugin one skill per tool or technology. According to the plugin-structure skill's `component-patterns.md` reference, it suits tool-specific expertise, complex tool configurations and tool best practices. In the example, each skill directory has a `SKILL.md` plus one supporting folder, which is `references/`, `examples/` or `scripts/`:

```
skills/docker/SKILL.md
skills/docker/references/dockerfile-best-practices.md
skills/kubernetes/SKILL.md
skills/kubernetes/examples/deployment.yaml
skills/terraform/SKILL.md
skills/terraform/scripts/validate-config.sh
```